**`requires_action` outranks the budget cap**

`requires_action` takes precedence over the budget cap at the session level in a Claude Managed Agents (beta) multiagent session: a thread waiting on `requires_action` outranks the cap there. The cap is the session budget, a single limit shared by all threads. What counts against it is each thread's consumption, priced at the model that served that particular thread, so threads on different models are not charged at one session-wide rate.